**The ten validation checks**

Enterprise Managed Auth for Claude connectors (Team and Enterprise plans) requires the authorization server to check the identity assertion, a signed JWT, on every token request. The checks run in this order:

1. Issuer
2. Keys
3. Signature
4. Type
5. Audience
6. Client
7. Subject
8. Time
9. Replay
10. Resource

A failed `resource` parameter is rejected with `invalid_target`. Any other failure is rejected with `invalid_grant`.